The last entry in each request from a property-maintenance agent is a one-turn reminder, so its developer's instinct is to mark that entry as the end of the cached portion. That is the wrong spot.

The reminder is a turn-scoped system message, a beta feature of the Claude Messages API (header `mid-conversation-system-clear-at-2026-08-21`) that is cleared once a later user message exists. Its blocks cannot carry `cache_control`: a cleared message is never part of a cache key, so a breakpoint there could never match. The prompt caching breakpoint belongs on the last `tool_result` block of the `user` message just before the reminders:

```json
[
  { "role": "user", "content": [
    { "type": "tool_result", "tool_use_id": "toolu_02", "content": "Unit 4: leak reported" },
    { "type": "tool_result", "tool_use_id": "toolu_03", "content": "Plumber free Friday",
      "cache_control": { "type": "ephemeral" } }
  ] },
  { "role": "system", "clear_at": "next_user_message", "content": "Group visits by building." }
]
```

That breakpoint still matches on the request that appends the next user message.